A person who has built a new product, or who has come across a tool worth sharing, may want to put it in front of the Product Hunt community. Launches and hunts for that purpose can be created and managed directly from the assistant. In Claude, this ability comes from the marketplace plugin named Product Hunt.